**Q: I'm fairly new to the Claude API platform. Somebody renamed one of our vaults and I can't remember what it was called before. Can the activity log tell me?**

It can confirm that the display name was part of an update, but it can't give you the earlier name. The Compliance API activity feed, `GET /v1/compliance/activities`, records a change to a vault's settings as `platform_vault_updated`, with `vault_id` identifying the vault. The optional `updated_fields` array lists setting names only, for example "display_name" or "metadata". Values are not recorded. Shortened, a rename could appear as:

```json
{
  "type": "platform_vault_updated",
  "vault_id": "vlt_01HX...",
  "updated_fields": ["display_name"]
}
```

Because `updated_fields` is optional, any code you write to read the feed should also handle activities that lack it.